An astronomy club keeps years of observation logs in folders that nobody named consistently. Its analysis agent immediately dispatches helpers by month, and half of them report that their assigned folder is missing. The developer now maintains a list of folder names by hand.

The orchestration mode example for the Claude API (Python SDK) suggests discovering the list before dividing the work. Its `Workflow` tool splits a large task into independent subtasks and runs them as parallel agents, and the tool's description says: "A useful default is hybrid: scout inline first to discover the work-list, then fan out over it."

Scouting inline means the main agent looks for itself, without subagents, to learn which logs exist. It then writes one prompt string per real unit of work into the tool's required `subtasks` array. The wording makes hybrid a default, so other patterns remain available. Fan-out multiplies token usage, so reserve the mode for work that justifies it.